**Which result field to use for cost accounting**

Cost accounting on stream-json results in the Claude Agent SDK for TypeScript has a designated field, one that is cumulative and spans every query-pipeline call. The per-turn `usage` field is narrower, because it is limited to the main loop. Release 0.3.223 put this distinction into the documentation and named the field for the job: `modelUsage`.